The upload option on Cowork's **Plugins** page installs a plugin from a file rather than from a marketplace. Select the option, then select the plugin package. Symbolic links shouldn't be used in a plugin or skill that you upload, because they are refused or left out. Pack the files that the links point to in their place.